**Q: How much accuracy do I give up by going from Opus or Sonnet down to Claude Haiku 5.5, and what do I save? Numbers, please.**

On the GPQA Diamond benchmark, the gap was six points. Claude Haiku 5.5 at `medium`, its default effort, reached 85% accuracy. Claude Opus 5.5 and Claude Sonnet 5.5 each reached 91%.

The savings were far larger in proportion. Per correct answer, Haiku 5.5 cost about a twentieth of what Opus 5.5 cost and about a tenth of what Sonnet 5.5 cost. These are results on one benchmark, so run the same comparison on your own traffic to see whether the accuracy difference matters for your outputs.